Next month, a web-hosting company wants a "diagnose my site" button that passes customer requests to a team of Claude agents. Its developer plans to wrap a sample script in a web endpoint and ship it as it is.

The script is Claude Platform's Python orchestration mode example, in which the model explores a task with a bash tool and then fans work out to parallel subagents. The fan-out pattern suits the goal, but the script is not ready for that endpoint. It has no sandbox: every command the model writes for the bash tool executes directly on the machine running the script.

Sandboxing should be added before the example is adapted for anything beyond local experimentation, and a customer-facing button is well beyond it. Until then, the developer can experiment locally, in a directory and environment that are comfortable to expose.